A researcher who writes Python scripts has a Zoom query typed out and an access token in hand, but is unsure how to send it and how to spot a failure.

According to the Zoom GraphQL API (Beta) reference in the partner-built Zoom plugin, part of Anthropic's knowledge-work-plugins repository, a request is an HTTP POST to `https://api.zoom.us/graphql` with a JSON body containing `query` and `variables`. Its Python helper uses `requests.post`:

```python
import requests

def graphql_query(query, variables=None):
    response = requests.post(
        'https://api.zoom.us/graphql',
        headers={
            'Authorization': f'Bearer {access_token}',
            'Content-Type': 'application/json'
        },
        json={
            'query': query,
            'variables': variables or {}
        }
    )

    result = response.json()

    if 'errors' in result:
        raise Exception(result['errors'][0]['message'])

    return result['data']
```

The helper parses the JSON response, raises the first error's message if the result contains `errors`, and otherwise returns `data`. Inspecting the body matters because the reference says GraphQL always returns HTTP 200. The JavaScript helper does the same with `fetch`, throwing `new Error(result.errors[0].message)`.